An events planner wants a separate Zoom calendar for each conference she runs, created by an app at kickoff, edited as plans shift, and removed afterwards. The developer she hired asks what the app must be allowed to do.

The relevant group is Zoom Calendar's calendars endpoints. According to the granular scopes reference in the Zoom plugin from Anthropic's knowledge-work-plugins repository, each uses an unsuffixed OAuth scope or its `:admin` variant. Create a new secondary calendar takes `calendar:write:calendar`. Get the specified calendar takes `calendar:read:calendar`. Update the specified calendar takes `calendar:update:calendar`. Delete a calendar owned by a user takes `calendar:delete:calendar`. The suffixed forms follow the same names, such as `calendar:delete:calendar:admin`, and the reference lists no `:master` variant for these four endpoints.